A contractor joining a logistics company tries to reach the team's build server from Claude Desktop and sees `Blocked by policy`. He spends an hour regenerating keys and checking ports, with no change.

For an SSH session in Claude Desktop, this message belongs with the organization's administrator. When Desktop shows `Blocked by policy`, or any message about the organization's settings, the user should send the administrator that message together with a link to the SSH for administrators guidance.

One more condition matters for people in managed setups. If the organization runs Claude Desktop on a third-party provider, such as Amazon Bedrock, some causes of SSH failures and some of the steps to fix them differ from the standard ones. In that case the contractor should also read the separate third-party SSH guide rather than relying only on the general troubleshooting steps.